`resource_link` is an MCP (Model Context Protocol) tool content type that works as a pointer: the result carries a `uri`, and the client fetches the content later. The tool-design reference of the `build-mcp-server` skill, part of the `mcp-server-dev` plugin in anthropics/claude-plugins-official, gives its shape with two optional fields, `name` and `description`, marked by question marks.

```
{ type: "resource_link", uri, name?, description? }
```